**Q: Does Claude use the regular `Bash` tool when it runs shell commands in Cowork? I'm seeing a tool name I don't recognize.**

It uses a different tool. In a Cowork session in the Claude Desktop app, Claude runs shell commands through Cowork's own `mcp__workspace__bash` tool rather than Claude Code's built-in `Bash` tool. Web fetches have a counterpart as well: Cowork provides `mcp__workspace__web_fetch` for them.

The distinction shows up in permission rules. Claude Code applies a deny rule that names the whole `Bash` or `WebFetch` tool to these Cowork tools too, but it never applies a `Bash` allow rule to `mcp__workspace__bash`.